The post-parity burndown prompt of Anthropic's Claude Code Migration Kit sets a strict rule for markers classified "fix now": "one marker, one change." Each `BUG(port)`, `TODO(port)` or `PERF(port)` fix ships as its own flagged change. That change re-runs the parity referee, the kit's parity check, and proves that the only behavior that changed is the marked defect. According to the prompt, "a fix that moves any other output is two changes, and a failed review."